**Model-naming errors and `404` in a Claude Code gateway test**

An error that names the model and any other `404` are two failure results of the minimal `POST /v1/messages` request used to test an LLM gateway for Claude Code. For an error that names the model, check that the gateway routes that name and that the provider serves it. For any other `404`, check the URL path, and also check that the gateway routes the name.